Thirteen characters on the left and 11 on the right are the longest arrow labels allowed in a TRES Finance transaction diagram. The left gap, from wallet to contract, runs from x=136 to 248; the right gap, from contract to wallet, runs from 408 to 504. Width is estimated at 7 pixels per character and compared with the span less a 20px margin. When `label_px_width > available_space`, the amount drops to 1 significant figure, and failing that only the symbol remains. This test is part of the Claude Code skill `tres-tx-story`.